**Lab Notebook: Rounds v4 to v7 of a Support Bot Hill-Climb**

*Invented entries from a `/claude-api hillclimb` run on a Claude-powered support bot. Each round analyzes failures, applies a change and reruns a fixed eval. The artifact being tuned is the bot's reference file. Train cases are read while iterating, and test cases supply the score that counts.*

**v4.** Added the missing refund rules. The test score rose slightly, but its interval overlaps the previous round's, so it is inside the noise band.

**v5.** Added shipping exceptions, which should have helped. The test score is again inside the noise.

**v6.** This is the third round in a row without clearing the band. Two or three such rounds on test, despite sensible edits, is the signal to stop editing content and spend one round categorizing. The early rounds worked because the failures really came from the reference file. The loop assumes that of every failure, and with the easy gaps filled the assumption no longer holds. What remains may come from the grader, the harness, the file's structure or plain variance.

**v7.** No content edit this round. The stall was detected on test, but the cases sorted are the train failures still outstanding, 14 in all. `v7/change.md` records the bucket counts in place of a diff: artifact gap 3, grader disagreement 4, harness/infra 2, structural 4, variance 1.

I told the user that 11 of the remaining 14 failures aren't artifact gaps and listed what each cluster needs. In the three gap transcripts the model guesses or searches for a fact it never had. Artifact gap is the one bucket where the ordinary content loop continues, so those three go back into it. The other clusters get dispatched bucket by bucket.